**Asking "are you done yet?" every minute**

A film-subtitling studio's tool has many agents proofread a season's subtitle files. To fill its progress display, the developer messages the main agent once a minute and parses whatever sentence comes back.

Claude Managed Agents (beta) reports this through events. The job is a workflow run, the background execution of a program that the agent wrote to run many agents, and you follow it on the session's event stream.

As the run starts, a `workflow_run.created` event shows the run's name, its description and its phases. A phase is a named stage of the run, such as "Read the contracts." Phase events then report progress through those stages.

The studio's tool can take its heading and its list of stages from `workflow_run.created`, update that list as phase events arrive, and drop the once-a-minute message.